The AI Fluency Framework, taught in Claude Academy's "AI Fluency: Framework & Foundations" course, is centered on four core competencies. They are known as the "4Ds": Delegation, Description, Discernment, and Diligence. These competencies sit at the center of the course's approach to AI Fluency, meaning the ability to collaborate with AI effectively, efficiently, ethically, and safely.